An event planner named Theo prepares his client material in a design tool and would like proposals to show up there. His proposals usually include a pricing table, and he wants to know what to expect.

The `canva` document preference in Anthropic's Small Business plugin creates the document as a Canva Doc through the Canva connector. Each run makes a new design, named with the date, and the content is placed verbatim. Theo should note the content limits, which `shared/artifact-style.md` sets along with the write rules: no tables, charts or links in a Canva Doc. His pricing table falls under that limit.

If Canva is not connected for a given run, the plugin's `shared/document-format.md` tells Claude to say so and fall back to the HTML artifact, a styled page in the conversation. The deliverable is not to be blocked.